**The `auth` object in a Retrieve a Credential response (Claude API, beta)**

The `auth` object in the example response of Retrieve a Credential, the Claude API beta endpoint that fetches a credential from a vault, holds only two fields: a `type` of `static_bearer` and an `mcp_server_url`. No token value is present, because sensitive credential fields are never returned.

```json
"auth": {
  "mcp_server_url": "https://example-server.modelcontextprotocol.io/sse",
  "type": "static_bearer"
}
```